Release 0.14.0 of self-hosted Claude Managed Agents, and any release before it, has extra upgrade changes on top of those for 0.15.0. They cover a required encryption key, web tools that are off by default, individually paused sessions that can run again, a required `egress.mode` on Kubernetes, and port 8400 listening only on `127.0.0.1` on Docker Compose. If your release is earlier than 0.13.0, also follow `CHANGELOG.md` in the 0.13.0 archive.